**Creation builders and update builders are different classes**

A developer holding fresh OAuth tokens for an MCP server might reach for the builders that first created the credential. For an update, the Anthropic Java SDK uses dedicated classes in Claude Managed Agents (beta), where credentials live in a vault. The replacement refresh token is set with `BetaManagedAgentsMcpOAuthRefreshUpdateParams`. The replacement access token, the new expiry and that refresh object are set with `BetaManagedAgentsMcpOAuthUpdateParams`.

```java
var refreshUpdate = BetaManagedAgentsMcpOAuthRefreshUpdateParams.builder()
    .refreshToken("xoxe-1-new-...")
    .build();

var authUpdate = BetaManagedAgentsMcpOAuthUpdateParams.builder()
    .accessToken("xoxp-new-...")
    .expiresAt(OffsetDateTime.parse("2026-05-15T00:00:00Z"))
    .refresh(refreshUpdate)
    .build();
```